The cross-plugin checks step of the `build-guide` skill (legal-clinic plugin, anthropics/claude-for-legal) offers to wrap skills from other plugins in supervision. The kinds it mentions are defined-terms checks, document consistency, section references and research verification. The student runs the check, the output flags uncertainty for the supervising attorney's review, and nothing goes out without the supervisor's sign-off. For each skill the supervisor names, Claude is told to record the skill name, when students should use it, and the supervision wrapper that applies: always reviewer, only when flagged, or never without supervisor.